Suppose a trace from Claude Platform contains an OpenTelemetry span you do not recognize, and you want to know what sits above it, what sits below it and which attributes it has. Span names, parents, children and attributes are listed at `https://platform.claude.com/docs/en/api/opentelemetry/spans.md`. Claude Platform calls this page the span reference.